**The one-result-per-message rule**

This rule of async tools on the Claude API limits each async call to a single `tool_result` block in any `user` message. An async call is a custom tool call that receives a running result first and more results later. Between any two results for the same call, there has to be a response from Claude. Adding a second `user` message is no workaround: the API merges consecutive `user` messages, so the two results would still have no response separating them.